Room for 1M tokens of context and up to 128K tokens of output is available from both a previous-generation Sonnet and the current Haiku, namely Claude Sonnet 4.6 and Claude Haiku 5.5. When sizing inputs for the Haiku model, do not reuse token counts measured with an older tokenizer. Identical text comes out roughly 30% higher under the newer tokenizer that Claude Haiku 5.5 uses, so the text occupies more of the window.